Something changed in a genealogy research agent on Tuesday. Its driver handles only `navigate`, `screenshot`, and `get_page_text`, yet calls now arrive for actions nobody wrote. The only edit was a new tracing subclass, `TracedBrowser(MyBrowser)`, which overrides `execute`.

That override is the cause. In the beta browser toolset of the Claude Python and TypeScript SDKs, a member (one browser action) that you don't implement is normally sent to the API as disabled. Once a class overrides `execute`, the SDK counts every member as implemented. Claude is then offered every member that's on by default, including those the three-member driver can't serve.

Set those members to disabled in `configs` before using the subclass. This Python snippet shows the shape with two names; extend it to each default-on member your driver lacks.

```python
browser = TracedBrowser(
    backend, configs={"find": {"enabled": False}, "zoom": {"enabled": False}}
)
```